The latest Claude lineup from Anthropic consists of four large language models: Claude Fable 5.2, Claude Opus 5.6, Claude Sonnet 5.6 and Claude Haiku 5.5. They differ in price, latency and intended workload, but they share a common set of capabilities. Each of the four accepts text and images as input, produces text as output, works in multiple languages and supports tool use.